ACE is Caylent's Anthropic Consulting and Engineering practice. Caylent, a cloud consultancy that builds and runs customer systems on Amazon Web Services, launched it in April 2026. The launch advanced the company's role as a Preferred Services Partner in the Claude Partner Network. Anthropic's Caylent case study called ACE the company's newest practice and described it as Claude-powered from day one.